**Q: I'm opening a pull request that adds prompt caching to a teammate's Claude API integration. She's skeptical that it changes anything, and honestly I get it. How can I let her check without taking my word for it?**

Include a cache probe in the same change. It's a scratch script in the project's own stack that sends one representative request twice, byte-identical, and prints `input_tokens`, `cache_creation_input_tokens`, `cache_read_input_tokens` and `output_tokens` for each call. She can run it on the code before your diff and again after, then compare the cache usage herself. The script exits non-zero when the second call's `cache_read_input_tokens` is zero, so the result is unambiguous. Tell her up front that each run spends real tokens.